**What remains after renewing an MCP tunnel certificate**

A manual renewal of a Claude Enterprise MCP tunnel's server certificate leaves two tasks: putting the certificate in use and correcting whatever stopped the daily renewal or the manual run. Docker Compose operators copy the new certificate to added hosts, then review the renewal schedule. Helm operators delete every pod that remains in `Init`, which makes it restart. They then go through the logs of the renewal CronJob's failed Jobs and inspect the egress policy rule named `cert-renew`.